If a cloud thread in your Claude project needs a command-line tool or a package that is installed only on your computer, the thread won't have it, because it runs as a cloud session. Make the tool available by installing it in the setup script of the cloud environment the project's threads run in. Projects, which let Claude run a stream of related tasks as parallel threads, are a public beta for Pro, Max, Ultra, Team, and Enterprise.